# Review notes on a team guide to SSH and WSL sessions in Claude Desktop

A teammate drafted onboarding notes for using Claude Code over SSH and in WSL through the **Code** tab of Claude Desktop. Three sentences needed correction.

**Draft:** "You can edit files in the file pane in any SSH session."

**Comment:** This depends on the remote machine. The file pane, where you edit a file yourself, handles most text files in SSH sessions on a Linux machine and in WSL sessions, provided Claude Desktop is v19.28495.1 or later. View-only cases include SSH sessions on a macOS or Windows machine, SSH or WSL sessions with a third-party provider, and cloud sessions. Add that Claude should be asked to make the edit whenever the pane is view-only.

**Draft:** "The integrated terminal always works."

**Comment:** Say that local and SSH sessions have it, then list the exceptions. It can be unavailable in some WSL sessions, and in some SSH sessions where the remote machine runs Windows. For the Windows SSH case, give both workarounds: ask Claude to run the commands, or connect with `ssh` in your own terminal.

**Draft:** "Change instructions and memory directly from the Environment card."

**Comment:** The **Environment** card belongs to the session details panel beside the chat. In an SSH or WSL session, you can view **Instructions** and **Memory** if the card shows them, but either one may be view-only. When that happens, ask Claude to change it.

**Suggested replacement paragraph:** "On SSH and WSL, check what your session allows. If a file, **Instructions**, or **Memory** is view-only, ask Claude for the change. If the terminal is missing in an SSH session on a Windows machine, ask Claude to run the command or use `ssh` yourself."